Dmitri, a game developer on a subscription plan, has a habit: whenever Claude Code says he has hit a limit, he changes models. It worked last week and did nothing today.

The result depends on which limit the message names. Last week he saw `You've hit your Opus limit`. The Opus limit and the Sonnet limit each apply only to requests to that model family, so running `/model` and choosing a model outside the family let him keep working.

Today the message is `You've hit your session limit`. The session and weekly limits are shared across all models in Claude Code, so switching models doesn't restore access. For those two, requests stay blocked until the reset time in the message. Dmitri should use `/model` as a way forward only when the message names Opus or Sonnet.